**Verification came through. Do I send `claude-mythos-5-2` to Amazon Bedrock now?**

Not in that form. `claude-mythos-5-2` is the ID for Claude Mythos 5.2 on the Claude API, Google Cloud, and Microsoft Foundry. Amazon Bedrock identifies the model with an inference profile ID, for example `global.anthropic.claude-mythos-5-2`. Check the endpoint as well: Bedrock serves Claude Mythos 5.2 through `bedrock-runtime` and through no other endpoint. The access rule that you just cleared applies on Bedrock too, since Claude Mythos 5.2 is available only to organizations verified through Anthropic's verification programs, such as the Cyber Verification Program.